A private GitHub plugin source reported as not found, or as needing a GitHub sign-in, reflects how the marketplace check fetches content: sources outside the marketplace are requested from GitHub anonymously. For a source hosted somewhere other than GitHub, no fetch happens, and the report says the check is deferred until the marketplace really synchronizes. Both behaviors belong to Validate Plugin Marketplace Archive (`POST /v1/organizations/plugin_marketplaces/validate_archive`), which Claude Enterprise organizations reach through the Plugins API.